After the context and the ID, a Claude Managed Agents call written in Go still needs one more argument, and its type depends on the operation. Updating an agent with `client.Beta.Agents.Update` ends in `anthropic.BetaAgentUpdateParams`. Listing versions with `client.Beta.Agents.Versions.ListAutoPaging` ends in `anthropic.BetaAgentVersionListParams`. Archiving with `client.Beta.Agents.Archive` takes `anthropic.BetaAgentArchiveParams`, and sending events to a session with `client.Beta.Sessions.Events.Send` takes `anthropic.BetaSessionEventSendParams`. These are the per-call params structs of the Anthropic Go SDK's beta namespace.

```go
iter := client.Beta.Agents.Versions.ListAutoPaging(ctx, agent.ID, anthropic.BetaAgentVersionListParams{})
```